A lab-notebook assistant for chemistry students, on Claude Opus 5.5, condenses older experiments with this Python:

```python
history = [summarize(messages[:-k])] + messages[-k:]
```

Afterwards the recent turns' `thinking` blocks fail the Claude API's prefix check, which preserved thinking runs to confirm that the preceding conversation is unchanged. The developer searches logs for one label and finds only some of the failures.

When the diff script `prefix_diff.py` prints `messages[i..j] replaced by 1 message(s)`, the break is `compaction_summary` (kind `blocks_replaced`): older turns were swapped in place for a shorter summary, with the tail intact. The API's diagnosis header is less consistent for this code. Depending on how much was removed, it may say `tail_kept`, `compaction_summary`, or `unknown` with `kind=blocks_replaced`. Identify the cause by the kind (`blocks_removed` or `blocks_replaced`) together with the attribution lines, not by a single pattern word.